**Q: What do I need before I can trigger a Claude Code routine through the API? I assumed the call would set the routine up for me.**

The call doesn't create anything reusable; it starts a run of a routine that already exists. A routine is a saved configuration of a prompt, repositories and connectors, and you create it first at claude.ai/code/routines.

On the account side, the experimental fire endpoint (`POST /v1/claude_code/routines/{routine_id}/fire`) needs a claude.ai account on a Pro, Max, Ultra, Team or Enterprise plan. Claude Code on the web, which runs sessions on Anthropic-managed cloud infrastructure, has to be enabled for it. You also need a bearer token generated for that specific routine in the Claude Code web UI.